# Code review: a marketplace check that passes broken content

This Python script was written to gate a release of a plugin marketplace for a Claude Enterprise organization. It uses the Plugins API, which takes an Enterprise Admin API key and is not offered to Claude Console organizations or those with HIPAA readiness enabled.

```python
import anthropic

client = anthropic.Anthropic()

client.organization.plugin_marketplaces.validate_repository(
    repository_url="https://github.com/example-org/claude-plugins",
)
print("marketplace OK")
```

**1. The result is thrown away.** `validate_repository` and its sibling `validate_archive` return the same `plugin_marketplace_validation_report`, and faults in the content appear there instead of as HTTP errors. A repository that cannot be read at all still yields a successful request with `valid: false`. The script would print "OK" in that case. Keep the report and test it:

```python
report = client.organization.plugin_marketplaces.validate_repository(
    repository_url="https://github.com/example-org/claude-plugins",
)
if not report.valid:
    raise SystemExit("marketplace validation failed")
```

**2. Decide how to treat warnings.** `valid` is `true` when `marketplace.json` is well-formed and `plugin_errors`, which has one `{name, error, error_code}` for each plugin a synchronization would skip, is empty. Entries in `plugin_warnings`, shaped `{name, warnings: [{message, error_code}]}`, leave `valid` alone. A gate that should stop on warnings has to inspect that list separately.

**3. Allow enough time.** A validation can take as long as 120 seconds, so the client's timeout belongs well above that. When the work does not finish in 120 seconds, the report carries `manifest_error_code: "marketplace_validate_deadline_exceeded"`.

**4. Check the key and the call volume.** Either `read:plugins` or `write:plugins` is enough; a key holding only `read:org_audit` or `read:compliance_org_data` is not. Each validation counts as a read, and the two endpoints share an extra cap of 10 validations a minute per organization. Nothing is recorded on the Activity Feed.